**Subagent definitions as agent team teammates in Claude Code**

A subagent definition in Claude Code can also serve as the basis for an agent team teammate. When you ask Claude to spawn the teammate, name the subagent type in your request. Claude Code then applies parts of that definition to the teammate. It doesn't necessarily apply all of it: which subagent scopes can be used, and which parts of the definition carry over, vary with the display mode.